Finding out who sent an organization invite in the Claude API means inspecting an actor object. When an API key sent it, the actor's `type` is `"api_actor"` and `api_key_id` identifies the key. When a User sent it, `type` is `"user_actor"` and `user_id` identifies the person. Separate actor objects cover service accounts, Admin API keys and Anthropic, and an unrecorded sender appears as null. This information sits in `created_by` on the `BetaOrganizationInvite` returned by the beta Create Invite endpoint (`POST /v1/organizations/invites`).